**Q: What does the Anthropic Sandbox Runtime do with a violation whose key doesn't belong to any command my process ran?**

A: It reports the key in a cleaned, shortened form. The Anthropic Sandbox Runtime files each violation under an attribution key, which is the wrapped command string by default or a `commandId` if the caller supplied one. When it encounters a key that no invocation of the current process registered, it sanitizes that key and cuts it to 100 characters, the same length used for attribution keys generally. The README notes in this connection that the carriers of the key are writable from inside the sandbox, so an unrecognized key may hold text the sandboxed process wrote.